**Turn-scoped system messages as reminders**

A turn-scoped system message is a `role: "system"` message that carries `clear_at: "next_user_message"`, a beta form on the Claude API. It delivers a per-turn reminder without breaking preserved thinking, which requires the history before a replayed `thinking` block to stay unchanged. Append it after the tool results and keep every earlier copy where it was sent. Without the beta, place a text block after the `tool_result` blocks and never remove it. On Claude Sonnet 5.5, neither form should be sent after every tool result.